A developer is launching a meeting-summary feature on the Claude API. There is no earlier version to compare with and no single right summary, yet his manager wants a quality number for each test meeting.

A model-graded pointwise rubric fits. It is a second Claude call that reads the input, a single output and a rubric (a list of quality criteria), and returns a score with a short explanation. The method suits three situations: no baseline exists, an absolute per-case number is wanted in place of a win rate, or the output is open-ended with clear quality criteria but no single correct answer, as with summaries, explanations and drafted emails. Here the judge would receive the meeting transcript, the summary and the rubric. The exact model that wrote the summary should not be the one grading it.